A novelist hears a friend praise a model that she can't use on her no-cost account, and she asks what she would need in order to try it. The model is Claude Fable, and access depends on the plan. According to Anthropic's pricing page, the Free plan doesn't offer Fable at all. Pro offers it through usage credits. On Max and Ultra, Fable can use 50% of weekly limits, the plan's usage cap for each week, and usage limits apply.

Her publisher might have an organization plan, where the terms differ. On Team, Fable can use 50% of weekly limits on premium seats. Enterprise (self-serve) and Enterprise (sales-assisted) both list Fable simply as included. For her own account, the choice is usage credits on Pro or the 50% share on Max or Ultra.